**Do I need a full evaluation framework to sweep several Claude API settings for cost?**

A small runner script is enough for a minimal eval. Each invocation handles exactly one configuration and does three things:

- It sends the frozen inputs, a fixed set of real requests, through that configuration.
- It saves every output along with its `response.usage`.
- It reports pass rate and cost per task.

A sweep is simply a loop that invokes the script once for each configuration. To compare three effort settings, for example, you call the script three times on the same inputs and line up the reported pass rate and cost per task, repeating trials so that the result clears the noise.